**Q: I encoded my Zoom PKCE values with ordinary Base64, so they have a few `+`, `/` and `=` characters. That passes the format check, doesn't it?**

It does not. The format test in the Zoom plugin's PKCE (Proof Key for Code Exchange) guide expects both the `code_verifier` (the app's random string) and the `code_challenge` (its hash) to match `/^[A-Za-z0-9_-]+$/`. That pattern allows only letters, digits, underscores and hyphens, so a value containing `+`, `/` or `=` fails. Both of these lines should print `true`:

```javascript
console.log('Verifier chars:', /^[A-Za-z0-9_-]+$/.test(code_verifier)); // true
console.log('Challenge chars:', /^[A-Za-z0-9_-]+$/.test(code_challenge)); // true
```

The guide's Android example encodes both values with `Base64.URL_SAFE or Base64.NO_WRAP or Base64.NO_PADDING`.